Fundraise Up for Organizations, a plugin listed in the Claude marketplace, connects an AI assistant to an organization's fundraising data, according to Fundraise Up's own description. The listing names three things that this connection lets users do: explore results, understand their donors and spot opportunities. It adds that this work happens without exporting spreadsheets or switching between dashboards.